Files belonging to one matter stay unread during work on another unless `Cross-matter context` is set to `on`. Context and overrides for the work come instead from the active matter's own `matter.md`, and drafts are saved in `~/.claude/plugins/config/claude-for-legal/corporate-legal/matters/<matter-slug>/`. These rules apply only where matter workspaces have been enabled, and they are part of the board-minutes skill in the corporate-legal plugin of Anthropic's claude-for-legal repository.